When is an account ready to talk about expansion? One sign is that it has started using new features, which shows that its engagement with the product is getting deeper. Another is growth in active seats, which indicates that the account is expanding and gives a rep a reason to reach out. Both readings come from the product signals table of the "Common Room Signal Types — Interpretation Guide", part of the account-research skill in the Common Room plugin.